# Glossary: five embedding ideas for Claude developers using Voyage AI

Because Anthropic offers no embedding model of its own, developers building search for Claude applications use an outside provider, such as Voyage AI by MongoDB. These terms come up in that work.

**Embedding model.** A model that turns text into a vector of numbers so that semantic similarity can be measured. Like a generative model, it relies on a powerful neural network to capture and compress semantic context. Voyage AI's quality is attributed to researchers who optimize every component of the process, including model architecture, data collection, loss functions and optimizer selection.

**Input type.** The `input_type` parameter, which labels text as a query or a document. A fixed prompt is prepended before embedding: `"Represent the query for retrieving supporting documents: "` for `"query"`, and `"Represent the document for retrieval: "` for `"document"`.

**Unit length.** Voyage AI embeddings are normalized to length 1. Dot product therefore equals cosine similarity while being quicker to compute, and Euclidean distance ranks results exactly as cosine similarity does.

**Matryoshka embedding.** A single vector that holds representations running from coarse to fine. Voyage AI models with multiple output dimensions generate them; `voyage-code-4`, whose default output is 1024 floating-point numbers, is one. Such a vector is shortened by keeping its leading dimensions and normalizing again.

**Quantization.** Conversion of high-precision values to a lower-precision format, requested through `output_dtype` on Voyage AI models that support it. Measured against 32-bit floats, 8-bit integers cut storage, memory and cost by 4x, and 1-bit binary values cut them by 32x.